Roughly 10% to 15% off the 1-hour prompt cache cost, after correcting for noise between sessions, was available on Claude Opus 5.5 when only 5% or 10% of turns followed a pause. The uncorrected figures from Anthropic's September 2026 runs were 10% to 18% at `high` effort and 8% to 13% at `medium`, the default. The advantage turned into a surcharge under constant long waits, reaching 9% to 10% with 20 minutes before every turn and 56% to 58% with 45 minutes. The technique behind these numbers is the keep-alive request, a 5-minute cache refresh sent with `max_tokens: 1`.